`SdkBeta` is the literal type that lists SDK beta features in the Python Agent SDK. It is used with the `betas` field of `ClaudeAgentOptions`, the configuration object for a session, to enable those beta features. The type has exactly one member, the string `"context-1m-2025-08-07"`.

```python
SdkBeta = Literal["context-1m-2025-08-07"]
```